**Q: Dots or dashes? I can't tell if the ID is `claude-fable-5.2` or something else, and I need the Mythos one as well.**

Dashes. Claude Fable 5.2 is `claude-fable-5-2`, and Claude Mythos 5.2 is `claude-mythos-5-2`. In Python code that calls the Messages API, the two migrations look like this:

```python
model = "claude-opus-5"  # Before
model = "claude-fable-5-2"  # After
```

```python
model = "claude-mythos-5"  # Before
model = "claude-mythos-5-2"  # After
```

Claude Mythos 5.2 is available only to organizations verified through Anthropic's verification programs, such as the Cyber Verification Program, so confirm that your organization has access before switching to that ID. The string swap is only the first step, since both new models reject some settings, such as forced `tool_choice`.